Visits, pageviews and traffic sources recorded in Amplitude, Mixpanel, Adobe Analytics or Matomo can be read from Claude by way of Windsor.ai, and the same holds for Plausible, Piwik PRO, Yandex Metrica and Microsoft Clarity. These eight web and product analytics tools are handled by one skill in the Windsor.ai for Web Analytics marketplace plugin, named `product-analytics`.